At a retail chain, an administrator edited the store-operations plugin in claude.ai, and the edit reached members although the plugin was fixed to one version. The developer saw `served_version_pinned` still reading `true` in the Claude Enterprise Plugins API.

On a pinned organization-owned plugin, what happens to a version an administrator saves in claude.ai depends on where the pin was last set and on the newest version before the save:

- **Pin set through the API:** the save is stored and not served until someone chooses it.
- **Pin set in claude.ai, newest version was the served one or one waiting for its content scan:** the save might become served without anyone choosing it, and `served_version_pinned` stays `true`.
- **Pin set in claude.ai, newest version was another one**, such as an unserved upload: the save is stored until chosen.

A pin set through the API before November 8, 2026 counts as set in claude.ai.